**Am I reading this right that the 3-statement-model skill adds stock comp when it rolls retained earnings forward?**

You are. The RE Roll-Forward check in the formula reference of the 3-statement-model skill, part of the model-builder plugin in Anthropic's anthropics/financial-services repository, takes prior retained earnings (RE), adds net income (NI) and stock-based compensation (SBC), then subtracts dividends (Div) and the retained earnings on the balance sheet (BS). The result must be 0.

```
RE Roll-Forward:        = Prior RE + NI + SBC - Div - BS RE  (must = 0)
DTA Tie-Out:            = NOL Schedule DTA - BS DTA      (must = 0)
```

The DTA Tie-Out must also be 0. It compares the deferred tax asset (DTA) on the net operating loss (NOL) schedule with the balance sheet's DTA.